**Errata for an internal Claude API wiki**

The lines below were found on a team wiki that had been edited piecemeal through late 2024. Each is followed by the change that overtook it.

> "Ask finance whether we're on Build or Scale."

Strike this. Both plans were deprecated on October 8, 2024. A standard feature suite, previously known as Build, replaced them, and further features were offered through sales.

> "Use an Instant model for small jobs, or fall back to Claude 2.1."

The Instant models were retired on November 6, 2024, along with Claude 1. Claude 2.1 is a poor fallback too: its deprecation was announced on January 21, 2025, together with that of Claude 2 and Claude Sonnet 3.

> "Keep an eye on the tokens per minute limit."

Rewrite for two limits. The Messages API dropped that one on November 20, 2024, in favor of an input tokens per minute limit and an output tokens per minute limit.

> "Organization resources can only be managed by hand."

Programmatic management arrived with the Admin API on November 21, 2024.

> "There's no official SDK for our Java or Go services."

Official SDKs for both languages were released in alpha on December 17, 2024. The Java SDK moved from alpha to beta on January 31, 2025, and had its first stable release on March 31, 2025. The Go SDK moved to beta on March 31, 2025, and to stable on May 22, 2025.